**The large CLAUDE.md startup notice in Claude Code**

The large CLAUDE.md notice appears when Claude Code starts and finds oversized instructions. Claude Code 2.1.281, released September 23, 2026, improved it to also count instruction files together. As a result, the notice caught setups where the instructions were spread across many mid-sized files, and it caught @-imports, the files that an instruction file pulls in with an `@` reference.